**Serving MCP server metadata to host applications in a standard way**

Clients like MCP host applications can read server metadata through one standardized interface when the service offering it follows the OpenAPI spec that the MCP Registry (in preview) defines. A marketplace or other aggregator, meaning a service that consumes the registry downstream and adds value, can implement that spec in addition to its usual role. An aggregator that does so is called a subregistry.